Oluwaseun serves his company's plugin catalog as static files from an object store that several teams can write to. He reviewed one version of the catalog and wants devices to accept that version and no other.

Claude Desktop on 3P supports this with the `manifestSha256` field of a plugin marketplace entry. It applies to `url` sources, which are marketplaces hosted over HTTPS, and holds the hex SHA-256 of `marketplace.json`. Claude Desktop refuses a file with any other digest.

```json
{
  "source": "url",
  "url": "https://plugins.acme.example.com/claude/marketplace.json",
  "manifestSha256": "<hex SHA-256 of marketplace.json>",
  "installationPreference": "auto_install"
}
```

Setting this field is how a `url` marketplace is pinned. If someone edits the hosted file, its digest no longer matches and Claude Desktop refuses it, so Oluwaseun updates `manifestSha256` whenever he approves a new catalog. A `url` marketplace on a public host needs this pin to install automatically.